**Q: Our project is brand new with nothing switched on. Which Google Cloud APIs do I turn on for the Claude apps gateway deployment?**

The Google Cloud example for Claude apps gateway enables ten service APIs as its first deployment step, all in one `gcloud services enable` command:

```bash
gcloud services enable \
  aiplatform.googleapis.com \
  artifactregistry.googleapis.com \
  sqladmin.googleapis.com \
  secretmanager.googleapis.com \
  iamcredentials.googleapis.com \
  iam.googleapis.com \
  compute.googleapis.com \
  servicenetworking.googleapis.com \
  run.googleapis.com \
  container.googleapis.com
```

Before running it, authenticate the `gcloud` CLI with `gcloud auth login` and select your project with `gcloud config set project "$PROJECT_ID"`. The project needs billing enabled. The example uses this one list whether you run the gateway on Cloud Run or on GKE. Enabling the Claude models themselves is a separate action that you take in Model Garden.